Some Claude for M365 traces and diagnostic logs can be missing from a custom OpenTelemetry collector that was set in the Claude admin console. Anything the add-in sent before it loaded the collector's settings, or between a failed read of those settings and the next successful one, went to Anthropic instead. That path always applies an allowlist filter that removes sensitive attributes from spans. Once the settings are loaded, the custom collector is the only destination for spans.